"I gave it the server URL and my client ID, so why are there no tokens?" An engineer building a bug-digest agent for a robotics team had expected Claude Managed Agents to sign in to Linear's MCP server for her.

The work is split in two. Obtaining the first access token and refresh token is the developer's task, and how to do it depends on the MCP server, so she follows that server's own documentation. Hosted MCP servers such as `mcp.linear.app` typically require OAuth bearer tokens, not the service's native API keys.

With both tokens in hand, she saves them as an `mcp_oauth` credential in a vault, the store where Anthropic keeps credentials on her behalf. The access token goes in `access_token`, and the refresh token goes in `refresh.refresh_token`. From that point Anthropic takes over renewal, refreshing automatically through the URL given in `refresh.token_endpoint`.